**Claude Desktop install blocked by an installation that doesn't exist**

While installing Claude Desktop on Windows, you might be told that a different installation is in progress even though nothing else is being installed. In that situation, launch the installer again as Administrator and see whether it proceeds. This Windows issue is known as the concurrent installation error.